**Credential `networking` and environment networking work together**

`networking` (C# and Go: `Networking`) on a vault credential in Claude Managed Agents (beta) names the hosts for which the real secret may replace its placeholder. It grants no connectivity. The environment has to allow the same host separately, which in a `limited` environment means an entry in `allowed_hosts`. Only when both permit the host can sandbox code make an authenticated request to it with that credential.